**vidiq-comment-insights**

`vidiq-comment-insights` is the part of the vidIQ plugin for Claude that examines YouTube comments. It finds four kinds of deidentified material from viewers: phrases, questions, objections, and desired outcomes. Transcripts serve as creator context for this work. The plugin's listing in the Claude plugin marketplace says to use the component for audience research, hooks, titles, scripts, or offers.